A project budget can be set in one of two units, money or hours, when a freelancer asks Claude to manage work in Bonsai. Creating the project itself and handling its tasks and due dates belong to the same area. Bonsai's stated aim is that users see a budget running out ahead of time. The Claude marketplace listing for the Bonsai plugin names this feature Projects.